**Am I right that a Porkbun API key can be locked down to particular domains before I hand it to an agent?**

Yes. The Porkbun MCP server, the official Porkbun plugin in the Claude marketplace, supports per-key domain and IP allowlists. An allowlist names what is permitted, and here the lists cover both domains and IP addresses. Because they are set per key, the limits belong to the individual key given to the agent. The marketplace listing says that these allowlists "let you scope a key to exactly what an agent should touch." It presents them as one of the features that suit the server to autonomous use, together with the Idempotency-Key that write tools attach to prevent double charges on retries.